**Questions and answers about Claude Code release channels**

*What does `autoUpdatesChannel` control?*
This Claude Code setting picks the release channel that background auto-updates and the `claude update` command follow. The value `"latest"` means the most recent release. The value `"stable"` means a version that is typically about one week old and that skips releases with major regressions.

*Which channel applies if nobody sets it?*
The key is unset by default, and Claude Code then follows `"latest"`.

*Where does the key go?*
Any settings file accepts it: user, project, local, or managed. An administrator who wants a single channel across an organization sets it in managed settings.

```json
{
  "autoUpdatesChannel": "stable"
}
```

*Can I change channels without editing JSON?*
Yes. Open `/config` and pick stable under **Auto-update channel**, and Claude Code writes `"stable"` to your user settings. Switching back to latest there removes the key. The commands `claude install stable` and `claude install latest` save the channel you name as well.

*Will moving to stable downgrade my installation?*
Switching from `"latest"` to `"stable"` in `/config` asks first. You can allow a downgrade or stay on your current version. Staying sets `minimumVersion`, the key that keeps updates from installing any version below the one it holds.

*Does the key apply to every install?*
No. Homebrew installs ignore it.

*How do I stop auto-updates altogether?*
Neither channel value does that. Set `DISABLE_AUTOUPDATER` in the `env` key of your settings to turn auto-updates off entirely.